# Review Comments on a Claude Code Onboarding Memo

The draft below was written for 30 developers who use Claude Code through a Claude Console (API) organization. Reviewer comments follow each quoted line.

> "We will request 250k tokens per minute (TPM) for each developer."

That figure belongs to a smaller band. The recommendation of 200k-300k TPM and 5-7 requests per minute (RPM) per user is for 1-5 users. Teams of 5-20 use 100k-150k TPM and 2.5-3.5 RPM, and teams of 20-50, which includes this one, use 50k-75k TPM and 1.25-1.75 RPM. Multiply the per-user TPM by headcount for the total: 30 × 75,000 gives 2.25 million TPM at the top of the range.

> "Everyone will attend a hands-on workshop in week one."

Flag this in the request. Unusually high concurrent usage, such as a live training session with a large group, may call for more TPM per user than the standard band.

> "If you see an auto-compact warning, you are out of quota, so contact the admin."

Please rewrite. A context or auto-compact warning is not a usage limit. It signals that the conversation is near the session's auto-compact window, the point at which Claude Code summarizes older history to free space. The right response is to reduce token usage.

> "We have no guidance on cost yet."

Add two habits: run `/clear` between unrelated tasks, and match the model to the job with `/model`. On API and cloud-provider plans, surprisingly high spend usually comes from long sessions that were never cleared or from Opus left as the default model.